**Architecture in the In-Meeting Apps guide**

The In-Meeting Apps guide of the Zoom plugin (in Anthropic's `knowledge-work-plugins` repository) divides a Zoom App into a frontend and a backend. The frontend runs in Zoom's embedded browser and uses `@zoom/appssdk`, calling `zoomSdk.config()` and `zoomSdk.getMeetingContext()`. It reaches the backend with `fetch`:

```javascript
fetch('/api/data')
```

The backend, built with Express on Node.js, takes care of OAuth token exchange, REST API calls, token storage in Redis and business logic.